**Q: I'm writing a parser for Voyage's embeddings responses. What shape is the JSON?**

Voyage AI's HTTP embeddings API returns a JSON object with the embeddings and the token usage. The embeddings guide in Anthropic's Claude Cookbooks shows this response for two sample texts embedded with `voyage-2`:

```
{
  "object": "list",
  "data": [
    {
      "embedding": [0.02012746, 0.01957859, ...],
      "index": 0
    },
    {
      "embedding": [0.01429677, 0.03077182, ...],
      "index": 1
    }
  ],
  "model": "voyage-2",
  "usage": {
    "total_tokens": 10
  }
}
```

There are four top-level fields. `object` is `"list"`, `data` is an array whose items each carry an `embedding` and an `index`, `model` gives the model name, and `usage` reports `total_tokens`.